**Tool loops and thinking: four topics**

A tool loop with thinking on the Claude API is the cycle in which Claude reasons, calls tools and receives results from the application. Anthropic's reference on thinking with tool use covers four topics: the blocks to send back, changes during a turn, tool choice, and where thinking appears. On the first topic, each assistant turn goes back exactly as it came, `redacted_thinking` blocks included. Thinking blocks stay in their assistant message, because one placed in a `user` message is rejected with a 400 error.